**Does `CLAUDE_CODE_DISABLE_EXPERIMENTAL_BETAS=1` still switch off auto mode's server checks in Claude Code after February 2027?**

Not on the Anthropic API. Server-side checks are the ones the server performs for auto mode, as part of the session's own model requests, before actions like shell commands run. Starting February 16, 2027, they stay on even with `CLAUDE_CODE_DISABLE_EXPERIMENTAL_BETAS=1` set. That holds whether Claude Code reaches the Anthropic API directly or through an address you configured in `ANTHROPIC_BASE_URL`. The earlier behavior is different: before that date, setting the variable to `1` while leaving `CLAUDE_CODE_AUTO_MODE_SERVER` unset turns the server's checks off, with some exceptions.